**I always sort exported messages by timestamp before storing them. Fine to do that with `created_at` on Compliance API remote session messages?**

Don't. The entries in the `data` array from `GET /v1/compliance/apps/sessions/remote/{claude_remote_session_id}/messages` already come ordered by their position in the transcript. The `created_at` field is a commit timestamp, and under concurrent writes two messages may share the same value or even appear inverted. Sorting on it can therefore put turns in the wrong sequence. Keep the order in which the endpoint returns the entries. Each one has a unique `id`, such as `csev_abc123`, for identifying the message in your own store.